**Q: I inherited an MCP tunnel in our Claude Enterprise org. How can I tell whether it's from the research preview? And since we already see the Tunnels page, we're cleared to upgrade, right?**

Open the tunnel's page in claude.ai. It's a research preview tunnel if the page shows a **Beta** badge or **Beta token**, or if it has no **Connect tokens** section. Any one of those signs is enough.

The page being visible doesn't clear you to upgrade. Organizations in the claude.ai research preview already have **Tunnels** in **Organization settings**, yet they must still ask for access before they upgrade. Send the request to your Anthropic account team, and include the organization ID shown under **Organization settings > Organization and access**.